A good velocity signal, as the veloVI reference in the scvi-tools skill of Anthropic's bio-research plugin describes it, has three marks. The streamlines plotted from RNA velocity follow the differentiation that is expected. Latent time, the pseudotime derived from velocity, correlates with known biology. Phase portraits, which are plotted for specific genes, show clear dynamics. RNA velocity here means an estimate of the future state of cells, modeled from unspliced and spliced RNA.